Claude Enterprise membership can prevent a person from approving any request in signing in with Claude, which is offered as a Beta Service. The example case has two conditions that hold together: every organization the person belongs to is a Claude Enterprise organization, and one of those organizations has verified the person's email domain. This is one instance of a broader rule that some people are unable to approve sign-in requests of any kind.